**The blocked site still opened**

A newsroom tools developer blocked a host for Claude, and `curl` requests to it are now refused. Later an editor asks Claude to open a page on that same host, and the page loads. The developer had also planned to block just one section of another site.

She is using a block entry, a Claude Tag domain entry that refuses requests to named hosts, managed through the Claude Tag API (beta, Claude Enterprise organizations only). It has two limits that matter here.

A block entry doesn't stop every way of reaching a host. Opening a page with Claude's fetch tool is one such way, so she should check which requests domain entries don't cover before relying on a block.

Blocking only part of a host is less dependable and can break some tools. The default block matches every port, method, and path of the host.